What should the very first request contain? A developer setting up a project-overview helper for a coding bootcamp has a reminder that asks Claude Fable 5.1 to request independent items together, and she is unsure whether to include it from the start.

A Python batching loop for Claude Fable 5.1 opens with the user's request alone:

```python
messages = [
    {"role": "user", "content": "Summarize pyproject.toml and README.md."}
]
```

The nudge enters later. After the model's first tool calls have run and their results are appended as a user turn, the loop adds the first copy as a turn-scoped system message, meaning a `role: "system"` entry with `clear_at: "next_user_message"`. That feature is in beta and needs the header `mid-conversation-system-clear-at-2026-08-21`. From then on, each set of tool results is followed by a fresh copy, and the model reads only the newest.